# How to prepare a machine for the Zoom Meeting SDK for Linux

These steps follow the `meeting-sdk/linux` skill of the partner-built Zoom plugin in anthropics/knowledge-work-plugins. The SDK builds headless bots, which join Zoom meetings without a GUI.

**1. Check the system.** The skill requires an x86_64 machine running Ubuntu 22+, CentOS 8/9 or Oracle Linux 8, with gcc/g++ that supports C++11 and cmake 3.16+.

**2. Install the development dependencies.** Package names differ between Ubuntu and CentOS.

```bash
# Ubuntu
apt-get install -y build-essential cmake \
    libx11-xcb1 libxcb-xfixes0 libxcb-shape0 libxcb-shm0 \
    libxcb-randr0 libxcb-image0 libxcb-keysyms1 libxcb-xtest0 \
    libglib2.0-dev libcurl4-openssl-dev pulseaudio

# CentOS
yum install -y cmake gcc gcc-c++ \
    libxcb-devel xcb-util-image xcb-util-keysyms \
    glib2-devel libcurl-devel pulseaudio
```

**3. Unpack the SDK.** Download the archive from marketplace.zoom.us, then put the headers, shared libraries, `qt_libs` and `translation.json` in place. The skill marks the final symlink as required.

```bash
tar xzf zoom-meeting-sdk-linux_x86_64-{version}.tar
mkdir -p demo/include/h demo/lib/zoom_meeting_sdk
cp -r h/* demo/include/h/
cp lib*.so demo/lib/zoom_meeting_sdk/
cp -r qt_libs demo/lib/zoom_meeting_sdk/
cp translation.json demo/lib/zoom_meeting_sdk/json/
cd demo/lib/zoom_meeting_sdk && ln -s libmeetingsdk.so libmeetingsdk.so.1
```

**4. Write the audio config file.** A headless machine still needs PulseAudio and a config file before raw audio works, and the skill ranks this as the #1 issue for raw audio in Docker. Its fix installs `pulseaudio-utils` alongside `pulseaudio` and creates `~/.config/zoomus.conf`.

```bash
apt-get install -y pulseaudio pulseaudio-utils
mkdir -p ~/.config
cat > ~/.config/zoomus.conf << EOF
[General]
system.audio.type=default
EOF
```

Starting PulseAudio with virtual devices completes the skill's audio fix after the file is written.